**Q: Experienced admin here. Can a project's usage tag travel on the model request itself, and what happens on untagged requests if `inferenceCustomHeaders` already sets that header?**

It can. In Claude Desktop on 3P (third-party deployments), each entry of the beta `usageTags` key (since 18.57950.0), which defines tags that users add to projects and optionally to chats and sessions, has a `header` string. When `header` is set, each model request that has the tag also carries the tag's value in that header.

A request without the tag keeps the value that `inferenceCustomHeaders` ("Custom inference headers") gives the header, so that value remains your fallback. One exception applies: Code sessions that a launcher starts never send the tag in the header.